**Tournament Bracket Maker: an overview of the Claude plugin**

Tournament Bracket Maker is a plugin listed in the Claude marketplace on claude.com, where its page carries an "Add to Claude" link. The listing describes a simple exchange: the user gives Claude the teams or players, and the result is a tournament bracket to print.

A bracket is the chart that shows which entrants meet in each round of a competition and how winners advance. The plugin offers two structures for it. The first is a knockout, an elimination format in which the loser of a match leaves the competition. The second puts a group stage before the knockout. In a group stage the entrants first play within smaller groups, and the plugin includes tables for that phase ahead of the elimination rounds.

Under the heading "What's included", the marketplace listing names two components:

- **Pagespool for Graphviz**, which connects to `api.pagespool.com`.
- **tournament-bracket-maker**, whose name matches the plugin's own name, written in lowercase with hyphens.

The plugin name, Tournament Bracket Maker, therefore refers to the whole package, while `tournament-bracket-maker` is one of the two parts inside it. Of those two parts, Pagespool for Graphviz is the one that the listing shows with a connection address.